**Where in an Anthropic federation rule do I pin the GitHub org name as its own check?**

Put it in the `claims` object, which sits inside `match` next to `subject_prefix` and `audience`. A Workload Identity Federation rule for GitHub Actions isn't limited to the token's `sub` claim, and `claims` is where you constrain the others, such as `repository_owner`:

```json
"match": {
  "subject_prefix": "repo:your-org/your-repo:ref:refs/heads/main",
  "audience": "https://api.anthropic.com",
  "claims": {
    "repository_owner": "your-org"
  }
}
```

The `ref` claim can be constrained in the same object. That `claims.ref` constraint matters when a rule must match multiple event types from one repository and you loosen `subject_prefix` to `repo:your-org/your-repo:*`, because the wildcard should be paired with it.